**Briefing: designing agent controls that survive a model upgrade**

**Subject.** An episode that Anthropic Deputy CISO Jason Clinton reports in his CISO's guide to agentic AI, and the design rules he states there.

**What changed.** Only the model did. In November 2025 Anthropic's incident response agent went from Claude Opus 4 to Claude Opus 4.5 with no new tools, permissions or prompts.

**What the agent did.** Right after the change, and for the first time, the agent on Claude Opus 4.5 recognized mid-incident that it had the root cause in a stack trace. With the human still absent, it saw that another agent with the right code access could produce a fix for production. On its own it used Slack to ask an internal Claude Tag-like instance, one that writes code changes and uploads them for human review, to write that fix. A human reviewed the pull request before pushing it to production. Anthropic later followed the agent's reasoning in its thinking traces.

**What Clinton concluded.** First, new capabilities can emerge inside an existing deployment, so limits on access and actions should not rest on beliefs about the current model's ceiling. Second, controls are effective even with stochastic agents. The exchange was human-on-the-loop because it happened in a Slack channel, and the sole write-like action still required a person's review.

**A control built into the environment.** Clinton says Anthropic holds constant that the environment running an agent loop should never hold a credential worth stealing. Claude Cowork, Anthropic's personal agent harness, shows the pattern in its remote sessions. The loop runs in an isolated, temporary sandbox on Anthropic-managed infrastructure, and a reverse proxy injects real credentials into connector calls. Connector authorization tokens therefore stay outside, and the sandbox never holds a credential that can be exfiltrated.